# How to choose who counts as an approver in Claude Approvals

A plain `seats: N` in a Claude Approvals policy file (`.claude/approvals.yml`) expands to `seats: [{ count: N, from: humans }]`. To be more selective about who approves a pull request, follow these steps.

**1. Turn `seats` into a list of sets.** Give each set a `count` between `1` and `16` and a `from` value. The rule is met only when each set reaches its count. Someone who belongs to several sets can count in all of them.

**2. Write a people list for `from`.** A people list names accounts, either as one item or as a bracketed list. The same lists are used under the `findings` key. An account without write access to the repository never counts.

**3. Pick the items.**

| To name | Write |
| :- | :- |
| All people, authors included, plus machine users (user accounts driven by a script or an agent) | `humans` |
| All bots and GitHub Apps, including Claude's apps and `github-actions` | `bots` |
| Both groups | `everyone`, alone and without brackets |
| No account | `nobody`, alone and only under `findings` |
| One login | `ana-acme`, single-quoted inside a condition |
| A team in the repository's GitHub organization | `acme/payments` |
| One bot | `bot:dependabot`, without the `[bot]` suffix |
| Claude's apps | `bot:claude` |
| The accounts a fact holds | `pr/authors`, `pr/opened_by` |

The `claude` account, which Claude's cloud sessions commit as, is not part of `humans`.

**4. Subtract accounts with `!`.** An item such as `"!pr/authors"` removes accounts. It needs quotes (single quotes in a condition) and a neighboring item that has no `!`.

```yaml
# in .claude/approvals.yml, on a rule
    verdict:
      claude: comments
      seats:
        - { count: 1, from: acme/payments }
        - { count: 1, from: [humans, "!pr/authors"] }
```

A payments team member with write access who isn't an author can fill both sets here.